A backend developer moves to a team making an app that runs inside Zoom. She has handled sign-in for server calls to Zoom before, and she is unsure whether users should be sent through a redirect in the same way.

Her doubt matches two common questions in "Forum-Derived Top Questions (Zoom Apps)", the forum checklist in the Zoom Apps SDK skill of the Zoom plugin for Claude: "Do I use OAuth redirects?" and "How does In-Client OAuth work?" The checklist groups them under "Auth Confusion".

Its answer pattern has two parts. The first is to explain In-Client OAuth (PKCE) and the required scopes. The second is to differentiate In-Client OAuth from REST API OAuth flows. A teammate answering her by that pattern would walk through In-Client OAuth with PKCE, name the scopes her app requires, and then set it apart from the REST API OAuth flows she already knows.